An organization reviewing Claude for Work or the Anthropic API may ask which compliance credentials stand behind these commercial products. Anthropic maintains one for information security management (ISO 27001:2022) and one for AI management systems (ISO/IEC 42001:2023). It also maintains SOC 2 Type I & Type II and a HIPAA-ready configuration with a BAA available. Those four items make up the list that Anthropic gives for its commercial products, and copies of the compliance documentation can be requested through the Trust Portal.